After Code Review skips a push from Claude Code's PR Steward under the **Skip reviews of Steward's own pushes** switch, a pull request might show a failed approval check, a billed review that nobody requested, or a passing check on commits that were never reviewed. Each is a possible response from Claude Approvals when a policy condition depends on Code Review's result. The passing case comes from counting an earlier review, for instance one kept by the policy's `reuse` key. If the **Claude Approvals** check fails, supply a fresh result with this comment:

```
@claude review
```